The finance lead at a patent-research startup wants the monthly model bill cut without shrinking what the research agent can read or write. The agent runs for long stretches on Claude Opus 5.

Claude Opus 5.5 fits that request. Prices per million tokens (MTok), input / output:

| Model | Price |
|---|---|
| Claude Fable 5.1 | $10 / $50 |
| Claude Opus 4.8 | $5 / $25 |
| Claude Opus 5 | $5 / $25 |
| Claude Opus 5.5 | $4 / $20 (cache reads $0.20) |

Opus 5 is half the cost of Fable 5.1, and Opus 5.5 goes lower. It keeps Opus 5's 1M context, 128K output, tokenizer and feature set, and is meant for long-running agentic coding and knowledge work. It is the previous Opus and still served. The move brings four breaking changes, among them that thinking can't be disabled.